"Think the problem through before you answer." is a line to place at the end of the system prompt when Claude Sonnet 5.5 runs with adaptive thinking and structured outputs on tasks needing a few steps of working out. It makes the model think first more often. At `high` effort, accuracy approaches the `xhigh` level for a modest rise in output tokens. At `low` and `medium`, accuracy improves but stays short of `high`, and the token increase is bigger.